A startup founder watching the budget for a language port sees that the plan pays for two independent checkers of the file-dependency list. She asks her engineer whether one would do.

The Claude Code Migration Kit anticipates the question in `prompts/01-dependency-map.md`, which has two skeptic reviewers verify the dependency map in parallel, with separate contexts and disjoint samples. The prompt admits the expense and defends it: "Two contexts cost double and are the point." Its stated evidence comes from the kit's dogfood work, meaning the kit's own use of its process. There, the prompt says, the map and inventory catches came from adversarial review and not from first drafts, and it cites RUN-NOTES for this. The engineer who follows the prompt keeps both reviewers.